Managed Agents on Claude Platform ship with web search as part of the agent toolset, enabled by default. The Messages API works the other way: a developer adds a `web_search` tool to the request's `tools`. Three things are missing from the Managed Agents form of web search: `max_uses` (the cap on searches in a turn), `citations` and `cache_control`.